Anthropic can turn off either the creation or the updating of environments for an organization on the Claude platform. Environments that already exist keep working in both situations. The beta Environments API reports each case with status 403: a disabled creation appears as `environment_create_disabled`, and a disabled update appears as `environment_update_disabled`.

```
error_code: "environment_create_disabled"   (HTTP 403)
error_code: "environment_update_disabled"   (HTTP 403)
```